**Q: If a client cancels a tool call on my MCP server, how do I stop the API request I already started? I'd also like a timeout.**

The Node/TypeScript v2 guide in Anthropic's mcp-builder skill handles both with one abort signal. Each tool handler passes `ctx.mcpReq.signal` to the shared helper that calls the upstream API, so a cancelled tool call also cancels its upstream request. The helper combines that signal with a timer through `AbortSignal.any`, and `fetch` aborts when the client cancels or after 30 seconds. In this code, `signal` is the value that the handler passed in:

```typescript
const response = await fetch(url, {
  headers: { Authorization: `Bearer ${API_KEY}`, Accept: "application/json" },
  // Aborts when the client cancels the call, or after 30 seconds
  signal: AbortSignal.any([signal, AbortSignal.timeout(30_000)])
});
```